**How do I check that my skills actually got picked up in a Claude Agent SDK session?**

Look at the system message with subtype `init`, which the Claude Agent SDK yields near the start of the stream, before Claude begins working. Its `skills` array names the user-invocable skills you defined with a `description` or `when_to_use` frontmatter field, together with the bundled skills that ship with Claude Code. Be careful how you read it: the array shows the same skills whether or not they are in the list you passed to the `skills` option. It confirms that a skill loaded from disk, but it doesn't tell you whether Claude is allowed to invoke that skill. Skills marked `user-invocable: false` are left out of the array.